Marta leads a mobile team and is tired of repeating the same house rules in every Claude Code session. She would like some checks to happen on their own at the right moments, without anyone having to remember them.

Hooks are the mechanism for this. The hook-development skill in Anthropic's plugin-dev toolkit defines hooks as event-driven automation scripts that execute in response to Claude Code events. Because an event sets them off, such as a tool about to run or a session beginning, nobody has to start them by hand. The skill names four uses: validating operations, enforcing policies, adding context and integrating external tools into workflows. Marta's house rules fall under enforcing policies. Loading project information at the start of a session falls under adding context.